**Preparing a retrospective from cycle data**

Before a retrospective, an agile coach called Mirela wants to show how much work a team took on during its last two-week stretch, how much it finished and what was left over at the end.

In Linear that stretch is a cycle. The linear-api skill reference in Anthropic's claude-tag-plugins repository lists `cycles(filter, first)` and `cycle(id)` as the reads in the Linear GraphQL API. Key fields include `number`, `startsAt`, `endsAt`, `completedAt`, `progress`, `scopeHistory`, `completedScopeHistory`, `issueCountHistory`, `issues` and `uncompletedIssuesUponClose`.

```graphql
{ cycle(id: "CYCLE_UUID") { number startsAt endsAt completedAt progress scopeHistory completedScopeHistory issueCountHistory } }
```

Mirela rarely needs to create cycles herself, because they are usually auto-created. When one must be made by hand, `cycleCreate(input: {teamId, startsAt, endsAt, name})` does it, and `cycleUpdate(id, input)` renames a cycle or edits its dates.